**Resuming into a new session ID in the Python Agent SDK**

Passing a session ID to the `resume` option of `ClaudeAgentOptions` normally continues that original session. Sometimes the goal is a branch instead: start from the earlier conversation but carry on under a different ID. The Python Agent SDK provides this through `fork_session`. Its default is `False`, and setting it to `True` alongside `resume` produces a fork with a new session ID.

```python
async for message in query(
    prompt="Try a different approach",
    options=ClaudeAgentOptions(resume=original_id, fork_session=True),
):
    print(message)
```